# Required and optional frontmatter fields in Agent Skills

The frontmatter of an Agent Skills `SKILL.md` file, which is the YAML block at its top, defines six fields. `name` and `description` are required. `license`, `compatibility`, `metadata` and `allowed-tools` are optional, and `allowed-tools` is also marked experimental.

| Field | Required |
| - | - |
| `name` | Yes |
| `description` | Yes |
| `license` | No |
| `compatibility` | No |
| `metadata` | No |
| `allowed-tools` | No |